`$client->messages->create()` can ask Claude to summarize a Files API upload when the user message holds two content blocks: a `document` block referencing the file's ID, followed by a `text` block with the instruction. In this Anthropic PHP SDK example (0.43.0 or later, no beta header), `$file` is the result of `$client->files->upload()`, the model is `claude-opus-5-6` and `maxTokens` is 1024:

```php
$message = $client->messages->create(
    model: 'claude-opus-5-6',
    maxTokens: 1024,
    messages: [['role' => 'user', 'content' => [
        ['type' => 'document', 'source' => ['type' => 'file', 'fileID' => $file->id]],
        ['type' => 'text', 'text' => 'Summarize this document.'],
    ]]],
);
```